**I've done application security for years and I'm curious about Trail of Bits. Are they only writing brand-new tooling, or do they also work on the established techniques?**

They do both. In its entry in Anthropic's Powered by Claude directory, a curated list of businesses that use Claude, Trail of Bits describes two lines of work. One is developing custom tools that target specific vulnerabilities. The other is improving traditional security tools, and the company names three examples: fuzzing, rules-based analysis, and secure software configurations. This description comes from Trail of Bits itself, and it sits alongside the company's statement that it uses Claude to enhance program analysis for security and vulnerability research in source code.